**As Owner, what do I hand the engineer when the only finding is our revoked CA?**

*Every certificate and token on our Claude Enterprise MCP tunnel is accounted for. Will calls recover if we just wait?*

Waiting won't help: calls fail until the certificate authority (CA) is replaced. Since nothing on the tunnel is unknown, your check lands in the revoked-CA case, and one question sets the order of work. Did a connect token leak? If so, have new connect tokens deployed first. After that, or right away if no connect token leaked, ask the engineer who runs the stack to follow the procedure called "If the CA was revoked." A CA whose key could be exposed must never be added again.